A newly hired operations associate at a small wealth practice opens the firm's portfolio software and finds that its connected tools can find a family, find its accounts, show what they are worth today and produce reports, but never hand back a list of positions. She wants to know whether Claude has guidance for software like that.

Anthropic's Claude for Financial Advisors plugin, in the GitHub repository `anthropics/claude-for-financial-advisors`, has a rules file for this case: `partials/rules/report-only-systems.md`. It covers a portfolio system whose tools identify households and accounts, look up a current value and run reports, but return no structured holdings. The rules say which actions are reads, when the advisor must confirm, how a report's period is set, how report links are handled, and where holdings come from. The plugin is a reference implementation that is not actively maintained.